When a matter has legal effect, the document published by the agency that originated the record is the one that governs. This caveat applies to results from an open data service that is run independently and is not an official government service. The service states it in its own Claude marketplace listing, published under the name Twinkle Hub.